**Q: In Linked billing, is the code that comes back on the redirect the credential I store for the customer?**

It isn't. After the customer approves your OAuth app, `auth.claude.com` redirects their browser back with a one-time code, and the browser delivers it to your back end. Your back end then sends that code to `auth.claude.com` in the code exchange and receives the connection's ID and OAuth tokens. The connection is the tie between the customer's Claude organization and your app.

After that exchange, Anthropic can bill the customer's organization for requests your back end makes for that customer. All of this is part of Claude Platform OAuth, which is in beta, so endpoints and parameters can change.